Vertex AI deployments of Claude, operated by Google, leave three recognizable marks. The SDK client's name contains `Vertex`, written `vertex` in Go. The host in request URLs contains `aiplatform`, as in `aiplatform.googleapis.com`. Access is granted with Google's own IAM roles for Vertex AI. The bare phrase "Claude Models on Google Cloud" is not such a mark: lacking "(Anthropic managed)" or "(Google managed)", it covers both offerings and can't tell them apart.